Restaurant owners using a menu costing assistant type loose requests such as "help with the lunch prices." Claude Fable 5 sometimes answers by recalculating figures settled earlier, reopening the owner's choice of supplier, and listing pricing strategies that it then discards.

This is overplanning on an ambiguous task, and a short instruction in the prompt keeps Claude Fable 5 from doing it:

```text
When you have enough information to act, act. Do not re-derive facts already established in the conversation, re-litigate a decision the user has already made, or narrate options you will not pursue in user-facing messages. If you are weighing a choice, give a recommendation, not an exhaustive survey. This does not apply to thinking blocks.
```

Each clause matches one of the owners' complaints: repeated facts, reopened decisions, and unused options. The final sentence exempts thinking blocks, so the restriction falls on what the restaurant owner reads and not on the model's reasoning.